**Avoiding a second confirmation for a Managed Agents custom tool call**

Consider a Claude Managed Agents client that approves a custom tool call, disconnects, and later reconnects to the paused session. All the call needs now is its `user.custom_tool_result`, not another approval. To recognize this case, the client searches the session's events for the `user.tool_confirmation` it sent earlier. The search is necessary because the `agent.custom_tool_use` event looks the same as before approval: its `evaluated_permission` still reads `ask`.